On the `web_search` and `web_fetch` entries in the `configs` array of `agent_toolset_20260401` (the built-in toolset of Claude Managed Agents), `allowed_domains` and `blocked_domains` have fixed size rules. A list takes 1 to 64 domains, each 1 to 255 characters long, and no domain may appear twice in the same list. Sending `[]` is rejected. When the entry should carry no restriction of its own, leave the field out or set it to `null`.

```json
{
  "type": "web_fetch",
  "name": "web_fetch",
  "enabled": true,
  "blocked_domains": null
}
```